**What exactly does the `source` dict look like when I pass Claude a PDF link from Python? I keep guessing at the keys.**

It has two keys, `type` set to `"url"` and `url` holding the link. It sits inside a `document` block, followed by a `text` block with your question. Here is the full call with the Anthropic Python SDK and `claude-opus-5-6`:

```python
client = anthropic.Anthropic()
message = client.messages.create(
    model="claude-opus-5-6",
    max_tokens=1024,
    messages=[
        {
            "role": "user",
            "content": [
                {"type": "document", "source": {"type": "url", "url": pdf_url}},
                {"type": "text", "text": question},
            ],
        }
    ],
)
print(message.content)
```

Define `pdf_url` and `question` as strings beforehand. Two conditions must hold: your platform has to allow URL sources, and an organization admin must not have turned off PDFs by URL in the Claude Console.